**Creating a client object for the Claude API in TypeScript or JavaScript**

Getting a client ready for Claude API calls takes two statements in server-side TypeScript or JavaScript. The first pulls in the default export of `@anthropic-ai/sdk`, and the second constructs an instance of it, here with an API key read from the environment.

```js
import Anthropic from '@anthropic-ai/sdk';

const client = new Anthropic({ apiKey: process.env['ANTHROPIC_API_KEY'] });
```

That default export is the class named `Anthropic`, the client of the Anthropic SDK for TypeScript.